`list_tabs` reports the tab inventory in the Claude API's browser use tool (`browser_toolset_20260801`). Your application returns a `browser_state` block, and the API renders `Available tabs:` followed by one line per tab, each indented two spaces, with `(current)` appended only to the active tab. If the block's `tabs` array is empty, Claude receives `No tabs available`.

```text
Available tabs:
  • tab_id tab-1: "Documentation" (https://example.com/docs) (current)
  • tab_id tab-2: "Pricing" (https://example.com/pricing)
```